**Test plan for a client of the transparency log endpoints**

Before a client for the Access Transparency transparency log goes on a schedule, these cases are worth running against fixtures. The log is in beta and is read through Anthropic's Compliance API under `/v1/compliance/transparency_log/`. A checkpoint is its signed statement of origin, tree size and root hash.

**Case 1: foreign origin with a valid signature.** Supply a checkpoint that is signed by a key in Anthropic's published key fingerprints but whose origin line names another organization. Expected: the client does not accept it as this organization's checkpoint. The signature proves only that Anthropic's transparency log service produced it, and the origin line must equal the self-derived `axt.anthropic.com/<organization UUID>`.

**Case 2: an unrecognized signature line.** Add a line whose leading 4 decoded bytes, the `key_hash`, match no key even after the key set is refreshed. Expected: that line is ignored, as is any line naming another origin.

**Case 3: a mixed key list.** Build a `log_keys` fixture in the order that `GET /keys` uses: ECDSA keys, then other algorithms, with each algorithm's current signing key first and the rest newest first. Expected: the client reports the first entry of each algorithm as that algorithm's current signer. The real array is never empty.

**Case 4: immutable responses.** Request the same full tile or full entry bundle twice. These never change and carry `Cache-Control: private, max-age=604800, immutable`. Expected: the client may answer the second request from its own private cache.

**Case 5: uncacheable responses.** Repeat requests for a checkpoint, a proof, the keys, a partial tile and a request that returns an error. All carry `Cache-Control: private, no-store`. Expected: the HTTP layer replays none of them.